Two internal MCP servers sit behind the same Claude Enterprise MCP tunnel: one is meant for everyone, the other for a handful of administrators. Having a route in the tunnel doesn't narrow the audience of the second server, since Claude can call a route for any member of the organization. The place to limit membership is the administrators' server, through access restrictions set on that server.